**Cookbook: jq filters for exported Security posture activities**

These recipes assume a file, `activities.ndjson`, in which your own job stored one Activity Feed activity per line. Fetching them requires the Compliance API to be enabled and a Compliance Access Key that covers the organization. The key needs one of two scopes, `read:compliance_activities` or `read:org_audit`.

*Keep only attestation changes from the Security posture page.*

```bash
jq -c 'select(.type == "org_security_control_attestation_updated")' \
  activities.ndjson > attestations.ndjson
```

*List attestations that ended.*

```bash
jq -c 'select(.action == "cleared" or .action == "lapsed")
  | {control, action, actor: .actor.type, status}' attestations.ndjson
```

Rows for `cleared` come from a `user_actor`, and `status` prints as `null` because a person's clear leaves out both `status` and `review_date`. Rows for `lapsed`, the automatic ending, come from a `system_actor` and show the value that ended: `completed`, `accepted_risk` or `control_failed`.

*List saves that kept the same value.*

```bash
jq -c 'select(.action == "renewed" or
  (.action == "changed" and .status == .previous_status
   and .created_at[0:10] <= "2026-10-23"))' attestations.ndjson
```

`renewed` is the normal label for such a save, while `changed` normally means a save with a different value. The second clause handles an exception. A `changed` activity dated on or before October 23, 2026 (UTC) may also be a same-value save, and equal `status` and `previous_status` give it away. Filtering on equality alone would be wrong here, since every `lapsed` activity also has the two fields equal.

*List attestations recorded where none existed.*

```bash
jq -c 'select(.action == "attested") | {control, status}' attestations.ndjson
```

This output excludes a same-value save that follows a `lapsed` activity. The feed labels that save `renewed`, so it appears in the previous recipe.